**An MCP server that answers under a path, behind a tunnel**

Suppose an internal server handles requests at `/mcp`. With MCP tunnels on Claude Platform (research preview), that path belongs in the incoming request, because the proxy passes the request path and query string to the upstream exactly as received and selects the upstream only by hostname. Appending `/mcp` to the upstream URL in the proxy's `routes` field fails when the configuration loads, with the message `invalid upstream (must be scheme://host:port)`.